Tens of thousands of test updates can go unapplied after only 20 minutes of delay in recording results. Three problems follow: engineers needlessly investigate a test that started failing for everyone after a bad merge, merges get blocked by flaky reds (intermittent failures) when a dependency flakes, and regressions become a risk because repaired or new tests stay unrun until recording catches up. Sachin Malhotra described these effects of lag between the result-recording listener and the test-choosing selector in Anthropic's test selection service.